**Q: Our fto-triage run came back "no obvious blocking patents." That's basically the same as a clean FTO opinion, isn't it?**

No. According to the fto-triage skill in the ip-legal plugin of Anthropic's claude-for-legal repository, that result means only that the triage didn't find a blocking patent. It does not mean the product is clear. The skill describes a formal freedom-to-operate (FTO) opinion as a professional legal judgment, usually by registered patent counsel, resting on a comprehensive search, full claim construction and an element-by-element infringement analysis against each claim of each relevant patent. The triage is described as "a structured first look at what might be out there," and a registered patent attorney or agent evaluates before anyone relies on it for a product decision.